**Q: How do I switch off individual features in the Claude add-ins for Microsoft 365? And can finance get a different list from everyone else?**

Use the `disabled_features` configuration key, which takes slugs (short feature names such as `thumbs` or `file.upload`). How you deliver it determines who it affects.

For one org-wide list, set it as a comma-separated manifest parameter:

```text
disabled_features=thumbs,file.upload
```

To vary the list per user, as in your finance case, return `disabled_features` from a bootstrap endpoint (set with `bootstrap_url`) as a JSON array:

```json
["thumbs", "file.upload"]
```

The Claude for M365 add-ins ignore unknown slugs, so it is safe to set a slug from a newer add-in version on an older deployment.